**Virtual desktops, temporary profiles and the Claude sign-in in Office**

On a virtual desktop that discards the user profile, people are likely to lose their sign-in to the Claude for M365 add-in. Desktop cleanup that deletes the storage Office keeps for add-ins is likely to have the same result. Browsers have an equivalent problem: temporary profiles, or a setting or policy that wipes site data at exit, will probably take the sign-in away every time the browser is closed.